**Catching skill name conflicts before uploading**

Name conflicts between new and leftover custom skills for Claude can be found before any upload begins. Write down the titles you plan to create, fetch what the workspace already holds, and keep every skill whose `display_name` appears among your titles. Deleting those matches is optional; the Claude Cookbook's October 15, 2025 tutorial leaves that step commented out, and a deletion takes all of a skill's versions with it. The fetch in the Anthropic Python SDK is `client.skills.list(source="custom")`.

```python
skill_titles_to_create = ["Financial Ratio Analyzer", "Corporate Brand Guidelines"]
existing_skills = client.skills.list(source="custom").data
conflicting_skills = [s for s in existing_skills if s.display_name in skill_titles_to_create]

# for skill in conflicting_skills:
#     client.skills.delete(skill.id)
```